Token usage and the reason a response stopped both describe a Claude message as a whole, so a Claude API stream delivers them in a message-level event. An application that works with raw stream events and wants to track tokens, or to read `stop_reason`, should watch for the event type `message_delta`. Incremental content travels in a similarly named but different event, `content_block_delta`.